Several hundred eval cases are too many to read by hand, yet a flawed case still distorts a comparison of Claude models or prompts. One remedy is to send each case to a model separately, with its prompt, its reference answer and an account of the grader's pass/fail rule, under an instruction like this:

```
You are auditing a single case from an evaluation suite. Given the prompt, the reference answer, and a description of how the grader decides pass/fail, flag any of the following. Be conservative - only flag when reasonably confident.
```

That setup is the per-case LLM auditor. For N cases it costs roughly N cheap-model calls, so get approval before running it.